**Q: We run workloads in AWS GovCloud. Can I paste that role's ARN into Claude Tag so Claude can use it from Slack?**

No. In Claude Tag's federated agent access, where Claude acts in Slack channels under your organization's agent identity, AWS GovCloud roles aren't supported, and neither are AWS China roles. The **Role ARN** field of an AWS role connection takes an IAM role in the commercial partition, written in this form:

```
arn:aws:iam::<account>:role/<name>
```

There is also a limit of one connection per role. A given role can be connected only once in your organization, so you can't add the same ARN as a second connection.